Wanting a different encryption key for customer-owned storage on Google Cloud Storage isn't something to solve by starting over on your own. With Enterprise Frontier Safeguards (beta) on Claude Platform, hold off on registering a bucket under a new name or applying a new setup file out of a new empty folder until you have taken an earlier step. The same wait applies when the default key can't be restored. That earlier step is contacting your Anthropic account team.